At the bottom of every eval report for a Claude-based restaurant menu translator, the developer types a note by hand: folder name, file count, date. Twice the note has been wrong because a file changed after it was written.

Hillclimb eval reports have a structured place for this provenance, the optional `source` object in `state.json`. The report shows it as a grey header bar.

```ts
source?: {
  path:         string,  // relative path of the data dir
  n_files:      number,
  content_sha:  string,
  generated_at: string,  // ISO 8601
}
```

The field that the handwritten note lacked is `content_sha`, a sha256 computed over the sorted (relpath, file-sha) pairs, meaning each file's relative path paired with that file's own hash. An edited or renamed file changes those pairs even when `n_files` stays the same. When `source` is absent, the renderer hides the bar.